The Claude API should be called from a back end that you run, and not from code that executes in a web browser. This guidance applies to applications built with the Anthropic TypeScript SDK, and internal tools get no exception. The reason is credential exposure: a key placed in a webpage's code can be copied by whoever is able to open that page, and the copied key then works for every action it is permitted to perform.